Synthesize Bio, a Claude marketplace plugin that generates gene expression data from a "virtual human," makes a specific claim about its output. Its listing states: "You can use this gene expression data just as if you had done a laboratory experiment on human samples." The data in question is produced by the platform's Gene Expression Model (GEM), and the statement about how it can be used is Synthesize Bio's own.